Placement decides which attachment field to use in a hillclimb eval report. An input artifact that belongs to the whole case renders above the first user turn and is listed on the `Example`. An artifact tied to one moment of the transcript, such as a document the model wrote or a plot it generated, renders directly below the content of that step. To get the second placement, an adapter adds the artifact to the optional `attachments` array (`Attachment[]`) of the matching `Turn` in the hillclimb state schema (v2), which covers artifacts either produced or consumed at that turn.